For debugging, the Zoom plugin's Linux transcription bot example (anthropics/knowledge-work-plugins) can keep a copy of the raw audio that it sends for transcription. This step is optional. Each time a mixed-audio buffer arrives from the Zoom Meeting SDK, the delegate class calls `debug_file.write(buffer, buffer_len)` if the stream is open, and its destructor later closes the stream. `debug_file` is a `std::ofstream` opened in binary mode, and the file it produces is called `meeting_audio.pcm`.

```cpp
std::ofstream debug_file;  // For debugging: save raw audio
debug_file.open("meeting_audio.pcm", std::ios::binary);
```